# Data dictionary: fields for a Claude usage-cost spreadsheet

The field names below belong to the spreadsheet, and each one captures something that changes a Claude price.

**Platform.** This field decides whose regional pricing is used. Anthropic's 1.1x data residency multiplier for US-only inference, defined for Claude 4.6 and later models, applies on the first-party Claude API, Claude Models on Google Cloud (Anthropic managed) and Claude Platform on AWS. Rows for Amazon Bedrock or Claude Models on Google Cloud (Google managed) need the partner's own regional prices.

**US-only.** Mark a Claude API row when the request set `inference_geo: "us"`. Mark a Claude in Microsoft Foundry row when its Azure-hosted deployment has the US Data Zone Standard type, which holds inference inside the United States at the same 1.1x. Global routing, the Claude API default, stays at standard pricing.

**Cache write tokens and cache read tokens.** Prompt caching needs two columns because it bills two operations, each relative to the model's base input price: a write when content is first stored and a read when a later request retrieves it. Caching cuts cost and latency for a document, conversation history or large system prompt that recurs, and the read multiplier differs by model.

**Batch.** Flag requests sent through the asynchronous Batch API, where input and output tokens both cost half. Caching multipliers stack with this discount.

**Prompt length.** Claude Haiku 5.5 rows need this value. Its batch rate per million tokens is $0.05 input and $0.25 output for prompts up to 100,000 tokens, the lowest listed batch rate, and $0.25 and $1.25 for longer prompts. Claude Haiku 4.5 has one listed batch rate, $0.50 and $2.50.